**Since `resources().add` and `resources().list` both take the session ID first, I wrote `resources().delete(session.id(), ...)` to detach something from my Managed Agents session in Java. Is that the right shape?**

The arguments are arranged differently for delete. In the Anthropic Java SDK, `client.beta().sessions().resources().delete(...)` expects the resource ID as its first argument, and the session ID travels inside `ResourceDeleteParams`, a class in `com.anthropic.models.beta.sessions.resources`:

```java
import com.anthropic.models.beta.sessions.resources.ResourceDeleteParams;

client.beta().sessions().resources().delete(resource.id(), ResourceDeleteParams.builder()
    .sessionId(session.id())
    .build());
```

The `resource` here is the object that `client.beta().sessions().resources().add(...)` returned, whose ID starts with `sesrsc_`. You can also find resource IDs by calling `client.beta().sessions().resources().list(session.id())` and reading `id()` on each variant. These methods are part of the beta Managed Agents API.